To have a Claude app's eval table split by task type, with a small language label next to each prompt and the annotators' raw notes hidden, the runner uses two fields of a `results.jsonl` row in the `/claude-api build-eval` layout. Hidden sidecar data, provenance IDs included, travels in `meta`, which is preserved but not rendered. Anything needed to interpret a score goes in the ordered `tags` list. Its first item supplies the table's section header, and the remaining items show as chips in the eval and transcript views.